# Two jobs of the skill-creator analyzer agent, compared

The skill-creator plugin in Anthropic's `anthropics/claude-plugins-official` repository defines an analyzer agent in `agents/analyzer.md`. That one file describes two modes, and their purposes differ.

| | Post-hoc analysis | Benchmark analysis |
|---|---|---|
| Starting point | A blind comparison in which a comparator chose a winner, A or B | The results of many benchmark runs of a skill |
| Purpose | Explain why the winner won and how the losing skill can improve | Surface patterns and anomalies across runs |
| Product | Improvement suggestions for the losing skill | Freeform notes that help the user understand skill performance |
| Suggests changes to the skill? | Yes | No |

In post-hoc mode, every suggestion carries one of three priority levels. A **high** suggestion would likely change the outcome of the comparison. A **medium** one would improve quality but may not change which side wins or loses. A **low** one is nice to have and brings a marginal improvement.

Benchmark mode has a descriptive aim. The analyzer reviews all run results and concentrates on patterns that aggregate metrics alone would not reveal. Its guidelines list four things for Claude to avoid in this mode:

1. Suggesting improvements to the skill, since that work belongs to the improvement step and not to benchmarking.
2. Making subjective quality judgments such as "the output was good/bad".
3. Speculating about causes without evidence.
4. Repeating information already present in the `run_summary` aggregates, the summary figures that have already been calculated in benchmark.json.

A proposal to add a validation script therefore fits post-hoc analysis, while an observation that one eval shows high variance fits benchmark analysis.